`osascript` is how the Claude Code iMessage plugin sends outbound messages on macOS. It runs AppleScript of this form against Messages.app:

```
tell application "Messages" to send …
```

The message text and the chat GUID, which identifies the destination chat, are passed through argv as arguments. Handing them over this way avoids escaping problems.